A user who wants new leads fitting an ideal customer profile (ICP) can both find them and import them straight from a conversation with Claude, according to a plugin listing in the Claude marketplace. The tool list includes `find-leads` and `import-leads`, whose names match those two actions. Both tools belong to the Clarify plugin, which connects the Clarify CRM (customer relationship management) system to Claude.